**Keeping a Postgres connection string out of `dbhub.toml`**

A connection string such as `postgresql://user:password@localhost:5432/mydb` doesn't need to be written into the configuration file of DBHub, the MCP (Model Context Protocol) server a Claude Agent SDK agent uses to query Postgres. The file can carry a reference instead:

```toml
[[sources]]
id = "production"
dsn = "${DATABASE_URL}"
```

DBHub looks that reference up in the process environment while loading its config. This works only if the variable is set first, so run `export DATABASE_URL=postgresql://user:password@localhost:5432/mydb`, with real values, before starting the Agent SDK script.